**Which beta and version go with Claude Tag Bundle Domain creation**

When a request allows or blocks hosts for the sessions that can use a Claude Tag Bundle, it calls a beta Claude API endpoint, Create Bundle Domain. Anthropic's curl sample for that call identifies the API version as `2026-10-21` in the `anthropic-version` header. It names the beta in a second header, where the date follows the prefix `experimental-claude-tag-`. Written out in full, that header is:

```
anthropic-beta: experimental-claude-tag-2026-10-21
```